**Can I give an MCP server an `https://` link to a hosted repository as a root?**

Not in Model Context Protocol (MCP) version 2026-07-28. A `Root` is a directory or file that the server can operate on, and its `uri` must start with `file://`. An `https://` address, or any other scheme, does not meet that rule. A valid root has this form:

```json
{
  "uri": "file:///home/user/repos/backend",
  "name": "Backend Repository"
}
```

The restriction may be relaxed in future protocol versions to allow other URI schemes, but that is only a possibility. Roots themselves are deprecated as of 2026-07-28 and remain in the specification for at least twelve months.